An IT administrator at a language school keeps a record of what each add-on can do. A colleague wants a marketing plugin for Claude, and he asks whether it only writes and reports or can also run commands on a computer.

It can run them. The listing for Helena by Enrich Labs states: "The connector can also execute arbitrary shell commands in an isolated sandbox with outbound network access."

Three details belong in his record. The shell commands, which are command-line instructions, are arbitrary, so they are not limited to a fixed list. They run in an isolated sandbox, a separated environment. That sandbox has outbound network access, which means commands there can reach out over the network. This ability sits alongside Helena's work on paid ads, SEO, social media and analytics.